Enterprise environments with compliance requirements may find it useful to switch off the 1M context window in Claude Code. Once it is off, models that default to the 1M window are limited to 200K, and the model picker drops its `[1m]` variants. The environment variable for this is `CLAUDE_CODE_DISABLE_1M_CONTEXT`, given the value `1`. Placed under `env` in a settings file, it applies each time `claude` runs.

```json
{
  "env": {
    "CLAUDE_CODE_DISABLE_1M_CONTEXT": "1"
  }
}
```